**`cache_creation_input_tokens` and `cache_read_input_tokens` for monitoring, in Python**

These two fields report prompt cache activity for each Claude API request: `cache_creation_input_tokens` counts tokens written when a new entry is created, and `cache_read_input_tokens` counts tokens retrieved from the cache. Both are found within the response's `usage`, or in the `message_start` event when streaming. This Python call prints the usage data:

```python
client = anthropic.Anthropic()

response = client.messages.create(
    model="claude-opus-5-6",
    max_tokens=1024,
    cache_control={"type": "ephemeral"},
    system="You are an AI assistant tasked with analyzing literary works. Your goal is to provide insightful commentary on themes, characters, and writing style.",
    messages=[
        {
            "role": "user",
            "content": "Analyze the major themes in 'Pride and Prejudice'.",
        }
    ],
)
print(response.usage.model_dump_json())
```